After inheriting a bike-share operator's infrastructure, a new hire finds no record of which version runs the connection between Claude and the fleet maintenance tools. She needs a newer version and worries that she must rebuild everything from scratch.

The connection is an MCP tunnel in Claude Enterprise, and its page in **Organization settings > Tunnels** answers her question. She sees a **Connect tokens** section, no **Beta** badge and no **Beta token**. All three signs together mean the tunnel runs release 3.0.0 or later.

Such a tunnel takes the standard upgrade to a new release and needs no replacement. For each install of the tunnel stack, she verifies the release, rebuilds any images the company built, prepares the release, applies the change and tests with a tool call. Had the page shown a banner or a Beta token, she would have chosen her path from that instead.